**Q: Does one bad value in the managed `sandbox` block make Claude Code discard our entire sandbox policy? What about credential entries?**

The block isn't dropped whole. Claude Code v2.1.283 or later validates each `sandbox` field in managed settings on its own, so one invalid value doesn't remove the others. Earlier versions drop every `sandbox` field except `credentials` when a value outside `credentials` is invalid.

Inside `sandbox.credentials`, each entry is handled according to its state:

- A recoverable invalid entry is degraded to `mode: "deny"`, and you get a warning.
- An unrecoverable entry is stripped.
- Valid entries stay enforced.

Watch for both outcomes, since a degraded entry now denies and a stripped entry is gone.